**Deciding between SKILL.md and references files**

To keep information discoverable without hogging the context window, a skill's author gives each piece of it a single home. Essential procedural instructions and workflow guidance stay in SKILL.md, the file every skill requires. Detailed reference material, schemas and examples go into files under `references/`, which is the preferred place for detail unless it is truly core to the skill. Nothing should appear in both locations. The skill-creator guide in Anthropic's financial-services repository gives this advice under the label "Avoid duplication."